**Adjusting the current model before replacing it**

An engineer runs a tool that summarizes customer reviews for hotel managers. Summaries are good, but they cost more and take longer than he wants. His plan is to swap in a different model and rewrite his prompts.

A setting on Claude Platform deserves a trial first. Several Claude models support an effort parameter, which trades intelligence for speed and cost. Tuning effort often works better than switching models.

He proceeds in this order:

1. Confirm that his Claude model is one of those that support effort.
2. Start at that model's recommended effort level.
3. Run his evals, meaning tests built from his own reviews and prompts.
4. Adjust the effort level based on the results.

If a lower level still passes his evals, he gains speed and savings while staying on the same model.